Per-token price lists tell the developer of a hotel channel-manager integration little about what one finished bug fix costs. He wants a reference point for Claude Fable 5.1 expressed in completed work.

Cost per solved task is the measure suited to comparing models on Claude Platform. On August 26, 2026, Anthropic ran Claude Fable 5.1 once, at its default effort level, on its subset of the SWE-bench Pro coding benchmark. Counted over 478 problems, the model solved 92.3% for $1.19 USD per solved task, priced as a customer's organization is metered.

The figure comes from a single run, and subset scores are not comparable to the public leaderboard. To get his own number, the developer runs a batch of real integration bugs, totals the spend, and divides by the count of fixes that pass.